**Keeping a Python agent away from `/etc`**

A university lab administrator runs an agent, written with the Python Claude Agent SDK, on a shared Linux machine. So far she has only asked it in the prompt to leave system configuration alone, and she wants code to enforce that.

A hook does this. It is an async callback that the SDK calls on an agent event, here `PreToolUse`, which fires before a tool call. The callback reads `file_path` from the tool's input and denies the call when the path starts with `/etc`:

```python
async def block_etc_writes(input_data, tool_use_id, context):
    file_path = input_data["tool_input"].get("file_path", "")

    if file_path.startswith("/etc"):
        return {
            "systemMessage": "Remember: system directories like /etc are protected.",
            "hookSpecificOutput": {
                "hookEventName": input_data["hook_event_name"],
                "permissionDecision": "deny",
                "permissionDecisionReason": "Writing to /etc is not allowed",
            },
        }
    return {}
```

The model receives the `permissionDecisionReason`, and the user sees the `systemMessage`. Other paths get `{}`, meaning no decision. She registers the callback under `PreToolUse` in the `hooks` field of her options.